Hana wrote a nightly export of the Slack channels configured for Claude at her consultancy. The file always has exactly 20 rows, although she knows that about 70 channels are set up.

Twenty is the default page size. The beta Claude Tag List Slack Channels endpoint of the Claude API takes an optional `limit` query parameter, the number of items to return per page, which ranges from 1 to 100 and defaults to 20. One request with the maximum covers her 70 channels:

```bash
curl -G https://api.anthropic.com/v1/organizations/claude_tag/slack_channels \
    -H 'anthropic-version: 2026-10-21' \
    -H 'anthropic-beta: experimental-claude-tag-2026-10-21' \
    -H "Authorization: Bearer $ANTHROPIC_API_KEY" \
    -d 'slack_workspace_id=T0123ABCD' \
    -d 'limit=100'
```

Past 100 channels, the export has to follow the response's `next_page` cursor as well. The `limit` value is ignored when `slack_channel_id` is passed.